Polling for a grading verdict without reading the event stream takes three lines of Python in Claude Managed Agents (beta). The verdict belongs to an outcome, the task and rubric that were sent with `user.define_outcome`. The client fetches the session by ID, then prints each evaluation's ID next to its result:

```python
session = client.beta.sessions.retrieve(session.id)
for ev in session.outcome_evaluations:
    print(f"{ev.outcome_id}: {ev.result}")
```

Output looks like `outc_01a...: satisfied`. The fetch is `client.beta.sessions.retrieve`, and the field being iterated is `outcome_evaluations`.